**Restart deadline for updates** and **Restart deadline for configuration changes** are two Claude for Government settings for Claude Desktop. The first sets how long a downloaded update can wait before the app restarts to install it, from 1 to 72 hours. The second, which applies to Claude Desktop 1.40609.0 or later, sets how long a member can put off restarting after the app detects a configuration change, from 0 to 336 hours (14 days). Unless set, both use Claude Desktop's own default.